To check how much an organization has used Claude Platform on AWS, what that usage cost, or which workspaces exist, a customer begins at the AWS Console, because sign-in goes through it. The destination, where the usage figures, costs, and workspaces appear, is the Claude Console at platform.claude.com.